The `anthropic_beta_plugin_marketplace` data source of the Anthropic Terraform provider accepts two optional arguments besides its required `marketplace_id`: `betas` and `organization_id`. The first, `betas`, is a list of strings. Its values are sent in the `anthropic-beta` header in addition to the `betas` set on the provider itself, so they extend the provider's list and do not replace it.

```hcl
data "anthropic_beta_plugin_marketplace" "example" {
  marketplace_id = "marketplace_..."
  betas          = ["..."] # placeholder header value
}
```